**Admin API keys in the Anthropic C# SDK**

Admin API keys became manageable from the Anthropic C# SDK in version 13.21.0 (2026-12-14), which added support for listing, reading, updating and deleting them. That release also introduced a `key_type` field and made it possible to filter the API key list by type and by principal. Deletion did not last: version 13.24.0, released on 2026-12-21, removed the endpoint that deletes Admin API keys.